Before a team demo, a developer on an online bookstore wants to show that an agent can write a release note while a deploy is still running. In rehearsal the fake deploy completes so fast that the draft shows up afterward, and the overlap is invisible.

She is using the Python tutorial client for async tools in Claude Managed Agents (beta, header `managed-agents-2026-04-01`), which run a custom tool in the background while the client messages the agent. Its stand-in for real deployment code sleeps for only 2 seconds, so it can finish before the agent writes the draft. Lengthening the sleep to 60 seconds gives the draft time to arrive first:

```python
def run_deploy(tool_input: dict[str, object]) -> str:
    time.sleep(60)
    if "branch" not in tool_input:
        raise ValueError("branch is required")
    return "Deployed to staging."
```

She then creates a new session, puts its `sesn_` ID in `session_id`, and runs the program again.